**Testing a model deny list from TypeScript**

An app built on the TypeScript Agent SDK can check a set of model names against a `deniedModels` list and get back `{ denied: boolean[]; warnings: string[] }`. Each model gets one Boolean, and `true` marks a model that some entry blocks. The warnings point out input that was ignored, along with entries whose reach is wider or narrower than they look. Treat `false` with caution: Claude Code additionally checks aliases and model overrides, so the model may still not be allowed. The call is `matchDeniedModels(models, deniedModels)`, available as alpha from Agent SDK v0.3.323 onward.